A founder who makes AI core to a company's technical and organizational development may want to know how each startup stage then looks, which tools suit each phase, and how other founders using those tools are compressing their timelines. Those three questions are taken up for every stage, from Idea through MVP (minimum viable product) and Launch to Scale, in the claude.com guide called "The Founder's Playbook: Building an AI-Native Startup".